A backend developer at a small logistics company has just started using a coding agent and hears that other teams share packaged instructions for their agents. She wants one place to browse them and copy the useful ones into her repository.

skills.sh is that place. It is a registry built by Andrew Qu, Chief of Software at Vercel, the platform developers use to build and deploy web applications and agents. A skill is packaged know-how that an agent can draw on. Anthropic published Skills as an open spec; Qu did not create skills inside Claude itself, and skills.sh is the part he built on top. On skills.sh she can discover agent skills, install them and pull a local copy into her own codebase.